**Questions and answers: visibility and reporting in Opus Growth**

*Can Opus Growth show whether a business turns up in AI answers?*
According to its listing in the Claude marketplace, the plugin reports whether ChatGPT cites the user. This is one of three measures of standing that it offers.

*What are the other two measures?*
They are the user's rank on Google and keyword search volume. Together the three show the user's position on Google and in AI answers.

*How much instruction does a report take?*
Opus Growth says it writes a report from a request of one sentence.

*What goes into that report, and in what format?*
The report is one PDF. It brings together ads data, data from Google Analytics 4 (GA4) and data from Google Search Console.

*Does the person who receives the PDF have to sign up?*
No. The listing states that the reader needs no account, so the file can be handed to a colleague or client who does not have one.

*Which listed tools are not part of a platform's create, edit or read set?*
Opus Growth names many of its tools after a platform and an action, as in `google_ads_read`. It also lists five that follow a different pattern: `get_report`, `account_snapshot`, `get_connection_status`, `ga4_link_google_ads` and `fetch`.